**Q: Gradial runs everything on Claude, right?**

No. Gradial, the enterprise marketing execution platform, built its architecture and agent harness as multi-model from launch. An orchestration engine routes each task to the best-fit model for that customer's context, since some tasks need strong reasoning and instruction-following, some need speed, and some need memory. According to Anthropic's case study, Gradial's biggest challenge was orchestrating tasks where the model had to do three things simultaneously: follow conditional instructions precisely, maintain governance across long workflows, and author content within complex design systems. Co-founder Anish Chadalavada said, "Enterprises need a true agent harness for marketing that orchestrates across complex workflows at scale."